Diego maintains a nightly job that copies customer facts, such as country, from a bookkeeping app's database to the Claude API. Where his database has an empty column, the job sends `null`, and those updates are rejected.

The job writes to user profiles, the API's records of entities a platform serves, through the beta Update User Profile endpoint, `POST /v1/user_profiles/{user_profile_id}`. Its `external_user_details` parameter holds details about the entity as the platform states them. Each field sent replaces the stored value, and omitted fields stay unchanged. A value cannot be cleared once set, and `null` is rejected, so Diego should leave empty fields out:

```json
{"external_user_details": {"country": "US"}}
```

He should also check his `anthropic-beta` header, because `external_user_details` is not accepted under the legacy `user-profiles-2026-03-24` and `user-profiles-2026-08-18` beta headers.